**Troubleshooting: an iOS simulator shut down, or stayed running, in Claude Code Desktop**

This entry covers the iOS Simulator pane, in public beta in Claude Code Desktop on macOS (Pro, Max, Ultra, Team, and Enterprise plans, but not Enterprise organizations with a HIPAA configuration enabled, and not with third-party providers). A "device" is a simulated iPhone or iPad.

*Symptom: the device is no longer booted.* Claude Code Desktop shuts down simulators that it booted itself. Check these triggers:

- You quit the app.
- You archived every session that attached the simulator.
- You detached the device from its pane and 10 minutes passed.
- On Claude Desktop v19.9903.0 or later, the device went about 60 minutes without use and Claude was idle in every local session. A pane showing the device on screen counts as use.
- Under that same idle rule, attached devices reached one per 8 GB of the Mac's memory. Any device except the most recently used one can then shut down after about 10 unused minutes. A simulator with some iOS services off counts as half a device.

*Symptom: the device is still running.* Three causes are possible:

- Device Hub, where Xcode 27 manages simulators, was running when a trigger fired. If only Device Hub was running and Claude Code Desktop is still open, the devices shut down after Device Hub quits.
- Apple's Simulator app was running, or you quit Claude Code Desktop before Device Hub quit. Claude Code Desktop doesn't shut the devices down in these cases.
- You booted the device outside Claude Code Desktop, for example in the Simulator app or Device Hub. Such devices aren't shut down automatically.

*Fix:* to stop the attached device immediately, click its name at the top of the pane and select the **Shut down** item, for example **Shut down iPhone 17**.